# Troubleshooting: `400 Bad Request` When an Updated MCP Client Calls a Server over HTTP

**Applies to:** Model Context Protocol (MCP) clients that follow SEP-2575, "Make MCP Stateless" (created 2025-06-18, Final). The current MCP specification is authoritative for anything changed after the proposal was finalized.

**Symptom.** The client skips initialization and sends a new-version request over HTTP, for instance `tools/list` with the `MCP-Protocol-Version` header. The server replies with `400 Bad Request` or `Unsupported protocol version`.

**Cause.** This is how a server that supports only the protocol version from before SEP-2575 responds. The proposal aims to preserve existing use cases, but dropping the handshake is a fundamental break in backward compatibility, and it required a new protocol version.

**Fix for a client that supports both old and new versions.** Treat the error as the signal to fall back. Over HTTP the client may attempt any new-version request first. After the rejection, it switches to the old version and performs initialization for its future requests.

**Fix for a client that supports only new-style, handshake-free versions.** Such a client uses its preferred version and handles `Unsupported protocol version` as a normal error. It has no need to probe with `server/discover` beforehand.

**Caution for STDIO.** The try-and-fall-back approach above is described for HTTP. On STDIO, a per-request error is not a dependable way to detect the server's version. A client that supports a handshake-free version as well as a legacy version requiring `initialize` **SHOULD** probe with `server/discover` before anything else, and use the result to determine which version to speak.